**Q: Usually my last Claude conversation comes right back when I open the pane in a workbook. Today I renamed the file and it didn't open by itself. Did I lose it?**

Renaming changes the behavior, but the conversation is still offered. In Claude for Excel, opening the Claude pane in a workbook where you used it before reopens your most recent conversation in that workbook and shows a notice saying so. Select New chat if you'd prefer a fresh one.

For a copy of the workbook, or the same workbook under another name or folder, the pane offers that conversation instead of reopening it. Select Continue to bring it back. History is stored locally in your browser and doesn't sync across devices.